The owner of a landscaping company got a useful set of numbers from Claude last month and wants the same thing again. She worries that the second version will be calculated differently and that the two months won't compare.

The report-builder skill in Anthropic's Small Business plugin, published in the GitHub repository anthropics/knowledge-work-plugins, handles this with a "report spec". A report spec is a fixed, written description of the report: its name, how often it runs, which window it covers, and how each number is calculated and where it comes from. Every report is resolved to this structure before any data is pulled. The spec is the thing that gets saved, and it is what makes the report repeatable, so the landscaper's next run starts from the same definitions as the first.